`bash_20250124` and `text_editor_20250124` are versions of Claude's bash tool and text editor tool that Anthropic released on February 24, 2025. Each kept the same functionality as its previous version. What changed was their dependence on computer use: both were decoupled from the computer use system prompt, and neither required a beta header on the Claude API.

```
bash_20250124
text_editor_20250124
```